**Handling a missing engagement ID in a Zoom Contact Center web app**

When no engagement ID is present, the Zoom Contact Center web example in Claude's partner-built Zoom plugin (anthropics/knowledge-work-plugins) ends up with an empty string. It gets there by combining optional chaining (`?.`) with `|| ""`, whether the data is the response to `getEngagementContext` or the payload of an event:

```javascript
currentEngagementId = ctx?.engagementContext?.engagementId || "";
currentEngagementId = evt?.engagementContext?.engagementId || "";
```

The status is reached with optional chaining too, as `status?.engagementStatus?.state` on a response and `evt?.engagementStatus?.state` on an event. In both kinds of data, the ID comes from `engagementContext.engagementId` and the status from `engagementStatus.state`.